**If I set `change_scan_effort: high` on the Claude Security GitHub Action, it wins over `scan_effort` for pull requests, as I understand it. True? And what are the other dials?**

True. `change_scan_effort` defaults to `low`, and `high` searches pull requests harder, overrides `scan_effort` there, and costs more. It is one of three effort inputs, and a fourth input controls parallelism:

| Input | Controls | Values | Default |
| --- | --- | --- | --- |
| `scan_effort` | The scan's tier | `low`, `medium`, `high` | `medium` |
| `change_scan_effort` | How hard pull requests are searched | `low`, `high` | `low` |
| `model_effort` | The lead session's effort | `low`, `medium`, `high`, `xhigh`, `max` | `high` |
| `scan_agents` | How many scan agents may run at once | A whole number from 1 to 256 | `8` |